A batch in the Claude Message Batches API, which processes Messages API requests asynchronously, has two size limits. It can contain up to 100,000 requests, and it can be up to 256 MB. Both ceilings apply per batch, so a batch of large requests can reach 256 MB while holding far fewer than 100,000 entries, and a batch of tiny requests can reach the count limit first.